Sonnet 4.5 on the Amazon Bedrock Invoke API, Sonnet 4.6 on Claude Platform on AWS, and Sonnet 5.5 on Claude Models on Google Cloud (Anthropic managed) were what older Claude Code versions used. One release moved the `sonnet` alias to Sonnet 5.6 and the `opus` alias to Opus 5.6, with two caveats. Claude apps gateway sessions got those models only once the gateway offered them, and Bedrock Invoke API users in EU and Asia Pacific regions could stay on Opus 5.5 and Sonnet 4.5. That release was v2.1.354.